**Q: I'm starting a new project on the Claude API and don't want to benchmark every model first. Is there a sensible default? We're building a coding agent that may run for hours.**

Begin with Claude Opus 5.6, whose model ID is `claude-opus-5-6`. It is the model to start with for most workloads, and it was built for long-running agentic coding and knowledge work, which describes your project. Multihour autonomous coding agents are one of its typical uses. The others are large-scale refactoring, complex systems engineering, vision-heavy workflows, and computer use, so the same model fits if your agent later has to work from images or operate a computer.